Keeping an MCP server evaluation report as a file takes one extra option, because the default behavior is to print to stdout. A run such as `python scripts/evaluation.py -t stdio -c python -a my_server.py -o evaluation_report.md evaluation.xml` stores the report in `evaluation_report.md` rather than printing it. The option responsible is `-o`/`--output` of `evaluation.py`, the script shipped with the mcp-builder skill in the anthropics/skills repository on GitHub.

```
  -o, --output          Output file for report (default: print to stdout)
```